`AnthropicFullAccess`, `AnthropicLimitedAccess`, and `AnthropicReadOnlyAccess` are AWS managed policies for Claude Platform on AWS that already grant `sts:GetWebIdentityToken` and `sts:TagGetWebIdentityToken`. Every IAM principal calling the API needs both of these AWS STS actions, whether it authenticates with SigV4 or an API key, because the platform's gateway calls STS as that principal to get a JWT that it forwards to Anthropic. A principal with administrator access has both actions too. A custom IAM policy has to grant them explicitly.